**The `tool_result` event in Cowork**

`tool_result` is the OpenTelemetry event that Cowork logs when a tool completes execution, as part of monitoring for Team and Enterprise plans. Besides the standard attributes, it carries `event.timestamp`, `event.sequence`, `tool_name`, `tool_use_id` (unique for the tool call), `success`, `duration_ms` (execution time in milliseconds), `error` (the message, if the tool failed), `tool_result_size_bytes`, `mcp_server_scope` (for MCP tools), `tool_parameters` and `tool_input`. The `success` value is the string `"true"` or `"false"`.